**Least-effort way to switch on prompt caching, Claude API, TypeScript SDK? Where does the setting go?**

Use automatic caching. Put `cache_control: { type: "ephemeral" }` at the top level of the object you pass to `client.messages.create`, next to `model` and `max_tokens`. The Claude API then caches the last cacheable block of the request. This is the simplest form of prompt caching, the feature that makes repeated context cheaper on later requests.

```typescript
const response = await client.messages.create({
  model: "claude-opus-5-6",
  max_tokens: 16000,
  cache_control: { type: "ephemeral" }, // top level
  system: handbookText,
  messages: [{ role: "user", content: "List the main topics" }],
});
```

Here `handbookText` is a long string that you reuse across calls. Expect full cost on the first request. Subsequent requests are cheaper for the cached portion only.